**Four mistaken beliefs about Claude Mythos 5.1, corrected**

*"It is a larger or pricier model than Claude Fable 5.1."* They are the same model, and neither the specifications nor the pricing differ. What sets Claude Mythos 5.1 apart is who may use it: only organizations that Anthropic's verification programs have verified. The Cyber Verification Program is one such program, and the way to request access is to apply to the program covering your use case.

*"Thinking has to be switched on."* Claude Mythos 5.1 uses adaptive thinking, and it is always on. On the Claude API, the effort parameter, which steers that thinking, defaults to `high` for this model.

*"Adaptive thinking is a new name for extended thinking."* The two terms describe separate modes. Extended thinking is the manual mode on earlier models, where the developer sets `budget_tokens`. Under adaptive thinking the model judges how much thinking a request needs, and effort is the developer's means of steering it.

*"Any recent Claude model can produce 300k tokens in a batch."* The 300k output ceiling requires the Message Batches API, the beta header `output-300k-2026-03-24`, and one of nine listed models:

- Claude Opus 5.5, Claude Opus 5, Claude Opus 4.8, Claude Opus 4.7, Claude Opus 4.6
- Claude Sonnet 5.5, Claude Sonnet 5, Claude Sonnet 4.6
- Claude Haiku 5.5

Claude Mythos 5.1 does not appear among them. Its stated max output is 128K tokens, which is the synchronous Messages API limit.